**Five changes sent, none took hold**

Marek's application sends Claude Code five settings changes in one request. One has a bad value. He assumes the other four went through and plans to resend only the corrected one.

That plan would lose four changes. When a request to Claude Code's `applyFlagSettings()` contains invalid settings, nothing in the request is applied, including the valid entries, and the earlier settings stay in force. Claude Code reports it this way:

```
apply_flag_settings: nothing in this request was applied and earlier settings stay in force. Fix or remove these invalid settings and send it again
```

Marek has two options for the bad entry: correct it or drop it. Either way, he then sends the request to `applyFlagSettings()` again with the four valid changes still in it, because none of them took effect the first time.